**I'm writing error handling for federation rule updates in the Claude API. Is there an endpoint-specific error code I should parse?**

One is listed. Beyond the general HTTP errors that any method can return, the Update Federation Rule endpoint (`POST /v1/organizations/federation_rules/{federation_rule_id}`) can respond with HTTP status 403 and the code `sandbox_egress_restricted`. You read that code from the response body at `error.details.error_code`, so inspect that path in addition to the status.

Your handler should also expect the status codes tied to the request's content. A 400 comes back for cases such as an archived rule or a reference to a service account or workspace that doesn't exist in your organization, and a 409 comes back for a duplicate `name`.